Older startup code sometimes fires a Claude API call, receives a single token of reply and ignores it. That pattern is the legacy way of filling the prompt cache ahead of the first user: the call set `max_tokens: 1` and the answer was thrown away. The current method asks for no output whatsoever, so nothing comes back to discard and no output tokens appear on the bill. Writing the cache is still charged as usual. The setting that does this is `max_tokens: 0`.